A developer building an internal tool for sales reps wants a query narrowed to each rep's own accounts, and he wants it to fail if it names a field that the rep cannot see. SOQL, the Salesforce query language, has optional clauses for this, according to the salesforce plugin's API reference in Anthropic's claude-tag-plugins repository. `USING SCOPE` accepts `everything`, `mine`, `mine_and_my_groups`, `my_territory`, `team` and `delegated`. `WITH SECURITY_ENFORCED` enforces field- and object-level security and throws an error if the user cannot see a referenced field. He also considered `FOR UPDATE`, which locks the returned rows for the transaction, but the reference calls it rarely useful over REST.

```
SELECT Id, Name FROM Account USING SCOPE mine WITH SECURITY_ENFORCED
```